**Q: We're a SolidWorks shop. I assume design-space-explore has some fallback or cloud route for us?**

It has neither. The `design-space-explore` skill in Anthropic's Claude for Manufacturing plugin works only with Autodesk Fusion on the desktop, with no cloud path and no fallback CAD backend. According to the skill, no connector currently reaches SolidWorks, Creo, NX or Inventor, so a customer on any of those tools has no path to it at all. The skill says to state this plainly rather than let a prospect discover it for the first time in a demo. It does keep a CAD-adapter layer, the interface that sits in front of the CAD backend, so that a CAD connector appearing later can drop in without a redesign.